Total cost, total token usage, and overall active users stay the same when employees begin using Cowork's features within claude.ai chat, yet a per-product report can shrink. From the time a user starts, their usage leaves the chat and Cowork figures for the Chat and Cowork unified figures; days before that remain under chat or Cowork. A Claude Enterprise Analytics API cost or usage report filtered by product picks the moved usage up only when `products[]` includes `chat_cowork_unified`.